Rolling Claude out to an entire organization's Excel users, or only to chosen users or groups, is a job for an admin in the Microsoft 365 Admin Center. The admin enables "Let users access the Office Store" (found at Settings, Org Settings, User owned apps and services), opens Settings, Integrated apps, Add-ins, looks up "Claude for Microsoft 365" in Microsoft AppSource, and assigns it. An admin role activated through Microsoft Entra Privileged Identity Management makes this fail, so use an account whose role is permanently active. The add-in delivered this way is Claude for Excel.